**Writing the audit script for a Claude API eval case set. What should it print?**

Have it load every case and report five things:

1. The rate of exact duplicates and near duplicates.
2. The balance across labels or categories.
3. The length distributions of the prompts and of the expected answers.
4. Schema validity, along with counts of missing fields.
5. Rows that are obviously malformed.

This script is tier 1 of a case-set audit, the programmatic pass over the full set. Its report exposes skew, duplicates, truncation and broken rows. It doesn't replace the close read of twenty to fifty sampled cases, which is tier 2.